Leticia Aziz has a tool-call payload saved from a bug report and wants to replay it exactly against her MCP server, with no reinterpretation of values. For quick manual tests, though, she would rather type short pairs than write JSON.

`mcpdo tools/call`, in the experimental `mcpdo` client from `@modelcontextprotocol/inspector`, takes arguments in four styles: `key:=value` positionals, `--tool-arg key=value` pairs, a single inline JSON object, or `--tool-args-json`. For the replay she uses inline JSON or `--tool-args-json`, because those two are passed to the server verbatim. For casual tests she uses the pair forms.

```bash
mcpdo @my-server tools/call echo message:=hi
mcpdo @my-server tools/call echo --tool-arg message=hi
mcpdo @my-server tools/call echo '{"message":"hi"}'
```

Each call must stick to one style, so Leticia cannot add a `key:=value` pair on top of an inline JSON object.